**The container ID: optional for reuse, mandatory for pending calls**

The container ID identifies a code execution container, the sandbox that runs Claude's code in programmatic tool calling on the Claude API. Passing it back on the next request reuses the container and keeps its state. In one case it stops being optional: while a programmatic tool call is waiting for the client's result, the API rejects a request that lacks it. With the Python SDK, the ID from the paused response goes in `container`:

```python
response = client.messages.create(
    model="claude-opus-5-6",
    max_tokens=4096,
    container="container_xyz789",
    messages=messages,  # history plus the tool_result
    tools=tools,
)
```